**New here. My company provides Claude Desktop through its own third-party setup, and a teammate's old notes about choosing a model in the Code tab don't match my screen. Where do I change effort?**

Look right next to the model name. In third-party (3P) deployments, Claude Desktop v2.110.0 (2026-09-15) switched the Code tab to the standard model picker, and effort became its own control beside the model name. You choose the model in the picker and set the effort level separately. If higher effort levels are missing for a model, your administrator may have capped it: the same release added `maxEffort` on `inferenceModels` entries, which hides that model's higher levels and holds Code sessions to the cap.